**Does "deprecated" mean `claude-sonnet-4-5-20250929` was shut off the same day?**

*Found this model ID in an old config and someone said it's deprecated. Confused about whether that's the same as gone, and what to replace it with.*

Deprecation and retirement had separate dates. Anthropic announced the deprecation of Claude Sonnet 4.5 (`claude-sonnet-4-5-20250929`) on September 30, 2026. The same announcement scheduled the model's retirement on the Claude API for November 30, 2026, two months later.

The recommended replacement was Claude Sonnet 5.5, whose model ID is `claude-sonnet-5-5`. Compare today's date with November 30, 2026 to see where your config stands, and plan the migration to Claude Sonnet 5.5 for any place where the old ID still appears.